**I've been retrying every 409 I get when changing a plugin's served version via the Claude Enterprise Plugins API. Conflicts clear up eventually, right?**

Some do, so look at `error_code` on the response from `POST /v1/organizations/plugins/{plugin_id}`. A `409` that has no `error_code` means an upload to the plugin, or another served-version change, is still running. A retry shortly afterward is the right response.

`409 skill_name_taken` needs action from you. It appears when the plugin sits in the library marketplace (the default destination for plugins created through the API) and the version you picked contains a skill whose name is now used by an organization skill. You have three fixes: pick a different version, upload a version with that skill renamed, or remove the organization skill in claude.ai.